**Task IDs and the task limit in Claude Code**

A task ID is the 8-character identifier that every session-scoped scheduled task gets in Claude Code. You can pass it to `CronDelete`, the tool that cancels a task by ID, and `CronList` shows the ID of each scheduled task. A single session can hold up to 50 scheduled tasks at once.